Do the Claude API's lifecycle dates carry over to a cloud platform? On the one that offers global, multi-region and regional endpoints and sets its own lifecycle dates, Claude Models on Google Cloud (Google managed), they should not be assumed. On the one where a request sends a deployment name, defaulting to the Claude API model ID (the alias, if the model has one), the Claude API lifecycle schedule is followed. That platform is Microsoft Foundry.